**Q: What are `llm_call` and `extract_xml` in the Cookbook's basic workflows code? Where do they come from?**

Both are helpers that the Python notebook "Basic workflows" (Claude Cookbook, December 2024) imports from a module named `util`. The import block is short:

```python
from concurrent.futures import ThreadPoolExecutor

from util import extract_xml, llm_call
```

Every request to the LLM goes through `llm_call`, which receives the prompt string. `extract_xml` takes a response and a tag name and returns what is inside that XML tag, as the routing sample does here:

```python
route_response = llm_call(selector_prompt)
reasoning = extract_xml(route_response, "reasoning")
```

`ThreadPoolExecutor` is there for the `parallel` function, which uses it to run calls concurrently. All of this is illustrative sample code, not production code.